`bash`, `write` and `edit` in the Claude Managed Agents (beta) agent toolset run every call unapproved until you change their policy, since the toolset default is `always_allow`. Set them to `auto`, so the server evaluates each call. Choose `always_ask` for one whose changes outside the sandbox you cannot undo, and for `bash` if you relay end-user text. Keep `always_allow` on `read`, `glob` and `grep`, which read sandbox files and change nothing.

```python
tools = [
    {
        "type": "agent_toolset_20260401",
        "configs": [
            {
                "name": "write",
                "enabled": True,
                "permission_policy": {"type": "auto"},
            },
            {
                "name": "read",
                "enabled": True,
                "permission_policy": {"type": "always_allow"},
            },
        ],
    }
]
```